**Worked example: tracing one question through an MCP client**

The Python project in the Claude Academy course "Claude with Amazon Bedrock" pairs a CLI application with an MCP (Model Context Protocol) server. Between them sits the MCP client, the component through which the application reaches the server and exposes its functionality to Claude. One question is enough to exercise the whole arrangement once both the server and the client are working.

Start the main application:

```bash
uv run main.py
```

Then type: "What is the contents of the report.pdf document?"

The expected sequence has four steps:

1. **Claude receives the tool list.** The CLI code asks the client for the tools that the server offers. The project's `to_bedrock_tools` function in `core/bedrock.py` automatically translates those MCP tool definitions into the format Claude understands on Bedrock.
2. **Claude picks a tool.** For this question, the choice is `read_doc_contents`.
3. **The client executes the tool.** The call runs on the MCP server, sent there by the client.
4. **Claude responds.** The document contents come back to Claude, which then answers the question.

Steps 1 and 3 are the two key moments at which the CLI code relies on the client. The first is fetching the available tools so they can be sent to Claude, and the second is executing a tool when Claude requests it. Claude makes the decision in step 2, but the client is what carries it out against the server.